**Q: New to Cowork plugins. Where does a skill file go, and what must be at the top of it?**

The component schemas of the create-cowork-plugin skill (in Anthropic's anthropics/knowledge-work-plugins repository) place a plugin skill at `skills/skill-name/SKILL.md`, written in Markdown with YAML frontmatter. Two frontmatter fields are required. `name` is a string identifier in lowercase with hyphens, and it matches the directory name. `description` is a string written in the third person that includes trigger phrases. A third field, `metadata`, is optional and holds a map of arbitrary key-value pairs such as `version` or `author`.

```yaml
---
name: api-design
description: >
  This skill should be used when the user asks to "design an API",
  "create API endpoints", "review API structure", or needs guidance
  on REST API best practices, endpoint naming, or request/response design.
metadata:
  version: "0.1.0"
---
```